`low` effort on Claude Fable 5.2 is stronger at coding than the same level was on past models, according to coding evaluations. In Anthropic's testing, its scores came close to those of Claude Fable 5.1 running at higher effort. Effort is the setting for how much the model thinks and how many tokens it uses. The `low` level suits high-volume workloads, with intelligent and fast subagents as one example. For agentic work at `low`, add system prompt text about finishing the whole task, since early stops are more likely at lower effort.